Inviting new people to a Claude Enterprise organization, removing members, changing their roles, and handling invitations that are still pending can be delegated through a custom role to someone whose role is "Custom." If that person only has to see who is in the organization, a lower level opens the Members page with no ability to edit it. The admin permission behind both is User Management, with "Can manage" for the actions and "Can view" for the read-only page.